**Gateways and public addresses in Claude Code 2.1.268**

A Claude apps gateway that starts with an empty `access_control.allow_cidrs` list has given a startup warning since Claude Code 2.1.268, and it warns once more, a single time, when the first request from a public address comes in. For organizations whose gateway is on a public IPv4 block that they own, that release also gave administrators a way to permit `/login` to it. The managed setting for this is named `gatewayInternalNetworks`.